**Is there a prompt trick to get parallel tool calls? My stock lookups come one ticker at a time.**

*I'm on the Claude API, and my stored history has a separate user turn for each result.*

Look at that history before you touch the prompt. Message history formatting is the likely cause when Claude calls tools sequentially although parallel calls would be better, and returning one result per turn is exactly the pattern to avoid.

Collect the output of every tool call from an assistant response, then send all the `tool_result` blocks together in ONE user message. If Claude emitted three `tool_use` blocks for three tickers, your reply is a single user message holding three `tool_result` blocks, one for each call, placed ahead of any text.